Ten thousand uncached input tokens, 50,000 cache reads, no cache writes and 2,000 output tokens come to $0.09 at Claude Opus 5.5 list prices: $0.04 plus $0.01 plus $0.04. The Python function below does that arithmetic on the `response.usage` of a `claude-opus-5-5` call, weighting 1-hour cache writes by 2.0 and 5-minute writes by 1.25. Other models have their own prices, so edit the three constants when switching.

```python
INPUT_PER_MTOK = 4.00
CACHE_READ_PER_MTOK = 0.20
OUTPUT_PER_MTOK = 20.00

def request_cost(usage):
    cache_writes = usage.cache_creation
    writes_1h = cache_writes.ephemeral_1h_input_tokens if cache_writes else 0
    writes_5m = cache_writes.ephemeral_5m_input_tokens if cache_writes else 0
    return (
        usage.input_tokens * INPUT_PER_MTOK
        + writes_1h * INPUT_PER_MTOK * 2.0
        + writes_5m * INPUT_PER_MTOK * 1.25
        + (usage.cache_read_input_tokens or 0) * CACHE_READ_PER_MTOK
        + usage.output_tokens * OUTPUT_PER_MTOK
    ) / 1_000_000
```